**Briefing: citation verification in the claude-for-legal law-student plugin**

*Main point.* The README for the law-student plugin, part of Anthropic's claude-for-legal repository on GitHub, tells students to connect a research tool before anything else, because the plugin's citation guardrails depend on one.

*What happens without a research tool.* The plugin keeps working. Every citation, however, is tagged `[verify]`, and the reviewer note placed above each deliverable records that sources were not verified. With a research tool connected, the plugin does more of the verification on the student's behalf.

*The connectors.* A connector links the plugin to a legal research service. Two are named:

| Connector | What it covers |
|---|---|
| CourtListener | U.S. court opinions, PACER dockets, citation verification |
| Descrybe | Primary-law search, citation treatment, quoted-language verification |

When a citation is retrieved through either service, it is tagged with its source and can be traced back. The README describes the connectors as "the difference between a verified citation and a citation you have to check."

*Citations from elsewhere.* Some citations come from the model's own knowledge or from web search. Those carry the tag `[verify]` or `[verify-pinpoint]`, and they should be checked against a primary source before anyone relies on them.

*Why the tags differ.* The plugin sorts its citations into tiers according to where they came from. The stated purpose is to send the student's verification time where it matters.